Three things must be in place before an MCP tunnel stack in Claude Enterprise can use your network's forward proxy. Image pulls and similar outbound connections need their own path. An organization that keeps an IP allowlist has to add the egress address of the forward proxy. The proxy itself must allow the stack to connect to Anthropic. On a fresh install, begin the forward proxy setup before starting the Docker Compose or Helm setup.